A travel-planning assistant built on `claude-sonnet-5-5` keeps each trip in a message thread and uses server tools. Its developer turns on Resumable Messages, the beta feature (header `resumption-2026-10-08`) that continues an unfinished turn from a resumption token, and assumes that the old recovery code still applies.

It may not. Resumable Messages has its own rules for use with the SDK, tools, message threads, and the Message Batches API, and its fixes replace other features' steps for the same stop.

On a thread with no usable token, the developer sends the full conversation in a new create request, unless only a `user` message is being added. If that request returns `thread_not_found`, the full conversation goes in a new create request too. A continue request from a paused response with no token and empty `messages` fails with `resumption_token_required`. Retrying a resuming request can run server tools again.